**Q: Do the screenshots my agent sends back to Claude cost anything? What about page text and logs?**

Yes to both. With the computer use and browser use tools on the Claude API, screenshot and zoom images that come back in tool results are billed as image input. Other returned content consumes tokens too. For computer use, that means the tool execution results passed back to Claude. For browser use, it means text results such as accessibility trees, page text, and console or network entries. All of this is in addition to the overhead of declaring the toolset, so an estimate that counts only the definition of `computer_toolset_20260801` or `browser_toolset_20260801` will come in low.